# Compliance Settings as a singleton resource in the Claude API

In the Claude API, Compliance Settings is a singleton resource, meaning that each organization has exactly one. Because only one exists, a request for it needs no identifier in the path. The Get Compliance Settings endpoint, which belongs to the beta organization part of the Claude API reference, retrieves it:

```
GET /v1/organizations/compliance_settings
```

The response is a `BetaComplianceSettings` object with up to three fields.

- `type` always holds the value `"compliance_settings"`.
- `state` is a `BetaComplianceSettingsState` and tells whether the Compliance API is enabled for the organization. It takes one of two shapes: `BetaComplianceSettingsStateEnabled`, whose own `type` is `"enabled"`, or `BetaComplianceSettingsStateDisabled`, whose own `type` is `"disabled"`.
- `access_transparency` is optional, so a client should be ready for a response that lacks it.

The meaning of `state` needs one qualification when organizations are nested. An organization that has a parent organization reads the state inherited from the parent's configuration. The exception is an organization for which the Compliance API is on by itself, which reads `enabled`. For an organization with a parent, then, a value of `enabled` can come from either place: the parent's configuration or the organization's own activation of the Compliance API.